**The `get_quote` Python stub**

`get_quote(make, model, year, mileage, driver_age)` is the Python function behind the quote tool in Anthropic's example customer support chatbot for the Claude API. It is a stub, meaning a placeholder implementation. It sleeps for 1 second and returns a fixed monthly premium of 100 USD. A real version can call an HTTP endpoint or a database to get the quote.

```python
import time

def get_quote(make, model, year, mileage, driver_age):
    """Returns the premium per month in USD"""
    time.sleep(1)
    return 100
```